**Reading RBAC roles from Go**

Role-based access control (RBAC) groups have create, update and delete methods in the Anthropic Go SDK, but RBAC roles have none of those. Roles are read in two ways. A page of them, typed `*pagination.PageCursor[anthropic.BetaRBACRole]`, comes from GET /v1/organizations/rbac_roles through the beta method `client.Beta.Organization.RBACRoles.List` and its `anthropic.BetaOrganizationRBACRoleListParams` query. A single `*anthropic.BetaRBACRole` comes from GET /v1/organizations/rbac_roles/{rbac_role_id} when the role's ID string is given to the beta method `client.Beta.Organization.RBACRoles.Get`.

```go
var query anthropic.BetaOrganizationRBACRoleListParams
roles, err := client.Beta.Organization.RBACRoles.List(ctx, query)

oneRole, err := client.Beta.Organization.RBACRoles.Get(ctx, roleID)
```